By March, only months after its adoption in late 2025, Claude Code had become the most popular agentic coding tool at one developer of self-driving technology, according to Anthropic's article "Running auto mode in production" (August 7, 2026). That company is Nuro, which Anthropic describes as the physical AI company working on universal Level 4 autonomous driving technology.